**Jitter in Claude Managed Agents scheduled deployments**

Jitter is the variation applied to the moment a Claude Managed Agents scheduled deployment actually fires, and its purpose is to spread load. It can reach up to 15% of the interval between runs. Two fixed bounds apply to it: a minimum of 5 seconds and a maximum of 9 minutes. A deployment's cron expression therefore does not fix the exact second at which a session starts.